**Q: Quick sanity check before I write my audio saver: on the Zoom Video SDK's `AudioRawData`, the buffer length is in bytes and not in samples, correct?**

Correct, `GetBufferLen()` returns bytes. `AudioRawData` is the object passed to raw audio callbacks such as `onMixedAudioRawDataReceived`, and the Zoom plugin's Linux guide in Anthropic's knowledge-work-plugins repository reads four values from it. `GetBuffer()` returns the PCM 16-bit samples, `GetBufferLen()` gives their length in bytes, `GetSampleRate()` gives the rate in Hz, and `GetChannelNum()` gives the channel count, where 1 means mono and 2 means stereo. The example passes all four along to play or save the audio.

```cpp
char* buffer = data->GetBuffer();           // PCM 16-bit
unsigned int len = data->GetBufferLen();    // Bytes
unsigned int sampleRate = data->GetSampleRate();  // Hz
unsigned int channels = data->GetChannelNum();    // 1=mono, 2=stereo

// Play or save audio
PlayAudio(buffer, len, sampleRate, channels);
```